`content_size_bytes` and `content_sha256` are two fields of a Claude API memory object (beta) that are always populated, whichever value the `view` query parameter has. `content_size_bytes` gives the size of the memory's `content` in UTF-8 bytes, and `content_sha256` gives its SHA-256 digest. Because both remain set under `view=basic`, where `content` is `null`, sync clients can diff memories and detect changes without fetching the text.